Building a review queue in Python for a Claude Enterprise organization starts with the IDs of requests for a higher spend limit that no admin has resolved yet. Those requests have the status `pending`. The status filter is a list, and the loop reads `id` and `status` from every request returned. An Enterprise Admin API key with the `read:spend_limits` scope is required, and Claude Console organizations are not supported. The Spend Limits API method in the SDK is `client.beta.organization.spend_limits.increase_requests.list`:

```python
import anthropic

client = anthropic.Anthropic()
pending = client.beta.organization.spend_limits.increase_requests.list(
    status=["pending"], limit=50
)
for request in pending:
    print(request.id, request.status)
```